**Why a budget handler did not fire**

An application watching a Claude Managed Agents (beta) multiagent session for a session-level `budget_reached` can miss a thread that has paused at the shared cap. This happens when a different thread is waiting for an answer at the same moment, since a pending ask outranks the cap in the session's report. Send the answer as usual: replying settles work in progress, and the budget lets such settle events through. In this mixed state, the value reported for the session is `requires_action`.